`/mnt/session/outputs/` is the directory where a Claude Managed Agents (CMA) agent writes its output files. The CMA API reference in Anthropic's launch-your-agent skill says to list those files only after the session's `status` is `idle`. Output files are re-finalized under a new `file_id` when the run settles, so an ID captured mid-run can return 404 on the `/content` download endpoint. The file is not lost when that happens: listing the session's files again finds it under its fresh ID.